An existing Anthropic commitment can be put toward an AI security product sold on the Claude Marketplace, provided the customer already has such a commitment. One product where this applies is Cyera, the platform that includes Cyera Agent Guardian, which is available for purchase through that marketplace.